# Annotated trace: a streamed web fetch, event by event

This trace follows one call to the web fetch tool, which retrieves a webpage or PDF for Claude, in a streamed Messages API response. The message has already started and a text block occupies index 0.

**1. The call opens.** A `server_tool_use` block announces the fetch and assigns it an `id`.

```sse
event: content_block_start
data: {"type": "content_block_start", "index": 1, "content_block": {"type": "server_tool_use", "id": "srvtoolu_xyz789", "name": "web_fetch"}}
```

**2. The URL follows.** It is carried in the `partial_json` field of an `input_json_delta`, at the same index.

```sse
event: content_block_delta
data: {"type": "content_block_delta", "index": 1, "delta": {"type": "input_json_delta", "partial_json": "{\"url\":\"https://example.com/article\"}"}}
```

**3. The stream pauses.** The content is being retrieved at this point. The gap sits between the streamed URL and the result, and it is expected.

**4. The result lands.** A new block of type `web_fetch_tool_result` starts. Its `tool_use_id` repeats the `id` from step 1, which ties result to call. Inside is a `web_fetch_result` holding the `url` and a `document` block; here the document's `source` is plain text, with the page text in `data`.

```sse
event: content_block_start
data: {"type": "content_block_start", "index": 2, "content_block": {"type": "web_fetch_tool_result", "tool_use_id": "srvtoolu_xyz789", "content": {"type": "web_fetch_result", "url": "https://example.com/article", "content": {"type": "document", "source": {"type": "text", "media_type": "text/plain", "data": "Article content..."}}}}}
```

**5. The answer resumes.** Claude's response continues after the result.

Fetches are also counted in a Messages API response's `usage` object. The field `usage.server_tool_use.web_fetch_requests` gives the number, for example `"server_tool_use": {"web_fetch_requests": 1}`, and sits beside `input_tokens`, `output_tokens`, `cache_read_input_tokens` and `cache_creation_input_tokens`.